**My team lead thinks trimming tokens from our Claude agent's requests will make its answers worse. Is she right to worry?**

Rarely. Most agent requests on Claude Platform carry tokens that never influence the answer, so removing them seldom costs output quality. The more realistic risk is that a change saves nothing: when Anthropic measured the trimming levers, not every one reduced cost.

There are two places to look. Input trimming reduces what enters a request, through dynamic filtering in the web fetch tool, image resizing, tool search with deferred loading of tool definitions, and programmatic tool calling. The context lifecycle governs what a long session keeps carrying, through context editing (which clears stale tool results) and automatic compaction (which keeps long loops from resending their whole history).